**Worked example: a weather question with Zod and the TypeScript tool runner**

The goal is to ask `claude-opus-5-6` about the weather in Paris, let it call a tool, and print the final answer. The tool runner, a beta helper in the Anthropic TypeScript SDK, does the intermediate work. It runs the tool when Claude calls it, handles requests and responses, maintains conversation state, and provides type safety and validation.

```typescript
import Anthropic from "@anthropic-ai/sdk";
import { betaZodTool } from "@anthropic-ai/sdk/helpers/beta/zod";
import { z } from "zod";

const client = new Anthropic();

const getWeatherTool = betaZodTool({
  name: "get_weather",
  description: "Get the current weather in a given location",
  inputSchema: z.object({
    location: z.string().describe("The city and state, e.g. San Francisco, CA"),
    unit: z.enum(["celsius", "fahrenheit"]).default("fahrenheit").describe("Temperature unit")
  }),
  run: async (input) => {
    return JSON.stringify({ temperature: "20°C", condition: "Sunny" });
  }
});

const finalMessage = await client.beta.messages.toolRunner({
  model: "claude-opus-5-6",
  max_tokens: 1024,
  tools: [getWeatherTool],
  messages: [{ role: "user", content: "What's the weather like in Paris?" }]
});

for (const block of finalMessage.content) {
  if (block.type === "text") {
    console.log(block.text);
  }
}
```

The tool is built with `betaZodTool()`, the recommended helper, which validates with Zod and needs Zod version 3.25.0 or higher. Its `inputSchema` is a `z.object`, and its `run` function is async. Because the weather report is an object, `run` encodes it with `JSON.stringify` before returning it.

Awaiting `client.beta.messages.toolRunner(...)` runs the loop and yields the final message. That message's `content` holds blocks, so the last loop selects those whose `type` is `"text"` and prints their `text`.